Support staff at a code-review service get a ticket: a customer disconnected their organization to "reset things" and now can't reconnect. The service changed its homepage yesterday, and its live Linked billing app in Claude Platform OAuth (beta) is waiting for Anthropic to approve that edit.

Until approval, customers who were already linked remain linked, and Claude requests billed to them continue to work. Unlinking is the catch: a customer who unlinks can link again only through someone on the app's **Test users** list. The service can add the email of a person who holds the Admin or Billing role in that customer's organization, and it should warn other customers against unlinking for now.

Spend caps are affected too. During this period, any change to a cap follows the rules for caps while testing.